A network engineer is tracking dropped connections inside a cluster. He fears that a sandbox pod whose request for work breaks halfway has lost its assignment for good.

`cma-dispatcher` from anthropics/anthropic-cli makes `GET /work-item`, the route where a pod collects its CMA session's work, safe to repeat. A work item counts as collected only once the response has been written to the connection. If the write fails, the dispatcher keeps the item for the retry.

Asking again after a successful call also works: the same pod, recognized by its verified identity, receives the same work item until the dispatcher closes it. Closing happens when the pod's `worker` container exits or the pod is gone. A closed work item is answered with 410, and the pod must not expect another.